Housekeeping with the Claude Admin API covers people, workspaces and keys in a Claude Console organization. For people, audit member roles and permissions regularly and delete pending invites that you no longer need. For workspaces, archive the unused ones. For API keys, monitor usage, audit each key's `expires_at` (the time at which the key expires) and rotate keys periodically. Both workspaces and API keys should carry meaningful names and descriptions.